**What happens when an MCP app's tool result is too large**

An MCP app is an MCP server that adds interactive widgets, such as forms, pickers and confirm dialogs, rendered inline in a chat. The widget gets its data from the text of a tool result, and the host application that runs the chat limits how long that text can be. The payload-budgeting reference of the `build-mcp-app` skill, part of the mcp-server-dev plugin in anthropics/claude-plugins-official, gives the limits: claude.ai and Claude Desktop truncate at roughly 150,000 characters, and Claude Code at about 25k tokens.

Once a result exceeds the cap, the host puts a file-pointer string where the server's JSON should have been. The widget's `ontoolresult` handler then receives something that is not JSON, and `JSON.parse` throws. What the user sees is a message along the lines of "Bad payload: SyntaxError: Unexpected token 'E'", which gives no hint that size caused the failure. For this reason, the reference treats a JSON parse error on `content[0].text` as a likely sign that the result went over the host's cap and was swapped for a file pointer.

One way to keep results small is to leave out whatever only the widget needs. Geometry, image bytes and other blobs that Claude has no use for should not travel in the tool result. The reference has a separate tool serve them, and the widget calls that tool after it mounts:

```js
const topo = await app.callServerTool({ name: "get-topojson", arguments: { level } });
```